Facilities at an architecture practice want desk cards for everyone in the Berlin studio's Claude organization, with names and emails. A developer has been retyping them from screenshots.

List organization users, part of the Compliance API, returns those records for one organization. In cURL:

```bash
curl --fail-with-body -sS -G \
  "https://api.anthropic.com/v1/compliance/organizations/{org_uuid}/users" \
  -H "x-api-key: $ANTHROPIC_COMPLIANCE_ACCESS_KEY" \
  -H "anthropic-version: 2026-10-21" \
  --data-urlencode "limit=500"
```

Replace `{org_uuid}` with the organization's `uuid` from the List organizations endpoint. The key must be a Compliance Access Key (`sk-ant-api01-...`) that has the `read:compliance_user_data` scope, or the call returns 403 Forbidden.

Each record in `data` carries `id`, `full_name`, `email`, `organization_role`, and `created_at`. Records arrive in order of organization join date, earliest first, and only active members appear. When `has_more` is `true`, pass `next_page` back unchanged as the `page` query parameter.